**Tracking Modal access in Claude Science**

Whether members may connect Modal cloud compute from the standalone Claude Science desktop app is governed by an organization setting. A change to it appears in the Compliance API feed (`GET /v1/compliance/activities`) with the earlier state in `previous_value` and the later state in `current_value`, each a boolean that may instead be null. Within a `ClaudeOrganizationSettingsUpdated` activity, the matching entry in `updates` has the type `claude_science_modal_enabled`.